**Driving enterprise AI transformation at scale in three steps**

For driving AI transformation at scale in an enterprise, Anthropic says it has developed an approach made up of three steps. By Anthropic's account, the work took place alongside companies it describes as industry leaders, with NBIM, Cox Automotive and Thomson Reuters given as examples. The phrase Anthropic uses for the result is "a proven three-step approach". This claim and the three company names appear in the Anthropic document titled "The Enterprise AI Transformation Guide".